**`/loop` and recurring scheduled tasks: time limit**

`/loop` and recurring scheduled tasks in Claude Code got a longer lifetime in version 2.1.330, released November 20, 2026. They were changed to run for up to 30 days, where the earlier limit was 7, and to say when they end. Two conditions apply. The 30 days hold only while the task's session keeps running, and any task made before that release still ends at 7 days.